A platform engineer named Kofi has been copying a Go dependency's source into his repository by hand, because Claude Code cloud sessions can't download it from `go.example.com`. His environment is Anthropic-hosted and set to **Limited** network access, and `go get` keeps reporting `The egress proxy does not look this Go module up`.

He can drop the manual copies by having Go skip the Go module proxy for that host. The host has to go in two places:

1. The cloud environment's **Allowed domains** field.
2. Go's `GOPRIVATE` variable, set in the environment's setup script, which runs before Claude starts working:

```bash
go env -w GOPRIVATE=go.example.com
```

There is a security cost to weigh. For hosts listed in `GOPRIVATE`, Go skips `sum.golang.org` verification, so Kofi should add only hosts he trusts.